Halfway through a long session, a bioinformatics researcher watches her agent write a note about a naming convention. She checks the server from another terminal, finds nothing yet, and wonders how often notes are sent up.

She is running the docker-memory demo from anthropics/claude-quickstarts, where the Python SDK's `EnvironmentWorker` keeps the container's memory directory in step with the server's memory store. The worker reconciles the two every 15 seconds, and the check happens after each tool call. It reconciles once more when the session ends cleanly. The interval can be changed through `memory_sync_interval` on `EnvironmentWorker`. To see what has reached the server, she reads the store's ID from `claude-lock.json` and lists its contents:

```sh
store=$(jq -r '.resources["./memory_stores/user-preferences.yaml"].id' claude-lock.json)
ant beta:memory-stores:memories list --memory-store-id "$store" --view full
```